The Bronto connector for Claude lets Claude attach an investigation playbook to a monitor in Bronto, the observability data platform. The playbook runs when the monitor fires. According to Bronto's listing in the Claude marketplace, the result is that "on-call starts from a diagnosis rather than a blank page." Monitors that Claude creates through the connector start muted, so they page no one until reviewed in Bronto.